**If our Inference hooks server crashes mid-scan and returns a 500, the prompt gets denied automatically, doesn't it?**

Not necessarily, because a 500 is not a deny. Inference hooks, available only to Claude Enterprise organizations, recognize a verdict only when the AI security server answers HTTP 200 with a parseable body whose `action` is `"allow"` or `"deny"`. A non-200 status, a body that can't be parsed, or any other `action` value is classed as a webhook failure. No verdict exists in that case, and your organization's failure handling setting determines whether the request is blocked or proceeds without inspection. When your server means to block something, it has to say so with HTTP 200:

```json
{"action": "deny"}
```